A theater's lighting-cue agent has a reference sheet of fixture channels, attached so that the agent cannot save changes to it. During one session the agent tidies the file with a shell command, the command succeeds, and its next lookups return the edited numbers. The developer suspects a bug.

This is expected behavior for Claude Managed Agents in a self-hosted sandbox. The sheet lives in a memory store, hosted by Anthropic and copied by the SDK worker (Python, TypeScript or Go `EnvironmentWorker`) to `/mnt/memory/<store-name>/`. Marking the store `read_only` protects it from upload, so the hosted version is untouched. The local files are not immutable: `bash` can modify them, and later tool calls in that session read the modified copy until the store next changes that memory.

If even the session's local view must stay fixed, the developer disables `bash` or mounts the path read-only.